**My agent got a `pause_turn` response while using the message thread helper in a Claude SDK. I assumed I need to send a dummy "please continue" message. Is that right?**

You don't need a placeholder message. The SDK helper for message threads, a beta Claude API feature that keeps the conversation on the server between turns, resumes a `pause_turn` response when you call its send method and pass no messages at all. The method name depends on the SDK language:

| Language | Method to call with no messages |
| --- | --- |
| Go, C# | `Send()` |
| Ruby | `send_message()` |
| Other SDKs, such as Python | `send()` |

In Python, with the helper stored in a variable named `thread`, the resuming call is:

```python
thread.send()
```